**Options in Claude's Mobile app restriction setting**

The Mobile app restriction setting, which Owners on Claude Team and Enterprise plans use to govern access to their organization from the Claude mobile apps, has three options. They are No restriction, Block unmanaged apps, and Block all mobile apps. The middle option, Block unmanaged apps, allows only Claude for Intune, which is for iOS and applies on Enterprise plans that have set it up.